When a Claude app uses a tool during a `/claude-api build-eval` eval case, the saved transcript splits the event into two turns. The first names the tool, holds its arguments as a pretty-printed JSON string, and may include the preceding reasoning under `thinking`. The second holds what the tool returned, also as a string.

```json
[
  {"role": "tool_call", "name": "get_quote",
   "content": "{\n  \"symbol\": \"AAPL\"\n}",
   "thinking": "Need the current price."},
  {"role": "tool_result", "content": "{\"price\": 187.42}"}
]
```

In `traces/<id>_rep<k>.json`, these entries use the roles `tool_call` and `tool_result`, with `name` on the call and `content` on both.